# Design Note: A Calendar for Launching Claude Enterprise

This note arranges the people, messages and sessions that the Claude Enterprise administrator guide recommends into one schedule.

**Champions.** Select 2–3 champions per department or team. Champions are enthusiastic early adopters who help drive adoption among their colleagues. Give them early access, advanced training, talking points and demo guidance, and open a Slack channel or Teams group where they can support each other. Recognize and reward their contributions.

**Two weeks before launch.** Send communications that highlight benefits and use cases.

**Launch day.** Publish an executive announcement, a getting started guide and the training schedule. Run All-Staff 101 Sessions at launch: 30–60 minute workshops on the interface, effective prompts, and core features like Projects and Artifacts. Repeat them later for new hire cohorts. Structured training of this kind builds habitual use and reduces the support burden on IT and champions.

**Week 1.** Share tips and tricks along with success stories from pilot users.

**Department sessions.** Hold targeted sessions built around each team's actual workflows, with an executive sponsor to signal leadership support. Team leads help identify high-value use cases, and attendees receive ready-to-use prompt templates. Book a follow-up 2–4 weeks after each session for questions that come from real usage.

**First 30–60 days.** Office hours matter most in this window. Champions staff these weekly or biweekly drop-in sessions and help users hands-on with real work.

**Ongoing.** Continue with weekly tips, monthly newsletters and quarterly business reviews, using several channels throughout.